# Optional properties on Claude API tool definitions

A request to the Claude API declares its tools in the `tools` array. Entries in that array, whether Anthropic provides them or a developer writes them, can carry optional properties that govern loading, permitted callers and input validation. There are six: `cache_control`, `strict`, `defer_loading`, `allowed_callers`, `input_examples` and `eager_input_streaming`. Support is not uniform, so the kind of tool decides which properties are usable.

Three kinds matter. Server tools, such as web search, run on Anthropic's infrastructure. Anthropic-schema client tools, such as bash and the text editor, have a schema that Anthropic defines while the application executes the calls. User-defined tools are the developer's own.

The three properties concerned with tool input show how support narrows:

- **`strict`** turns on strict tool use, which makes tool names and inputs follow the tool definitions. It has the widest reach of the three. The exclusions are `mcp_toolset`, `computer_toolset_20260801`, `browser_toolset_20260801` and the wait tool.
- **`input_examples`** supplies sample input objects that demonstrate to Claude how a call should look. User-defined tools and Anthropic-schema client tools take it, apart from the two toolsets just named and the wait tool. Server tools do not.
- **`eager_input_streaming`** selects how a tool's input streams: `true` gives fine-grained input streaming, and `false` retains standard buffered streaming. Only user-defined tools support it.

The wait tool (`wait_20261101`), a client tool that is part of async tools, is the most restricted. Among the six properties it takes `cache_control` alone. Adding any of the other five produces a 400 error from the API.